**Q: Am I right that a Sentry issue has separate endpoints for a tag's top values and for its full list of values? And can I leave a note on the issue?**

You are right, and notes are supported as well. The `sentry-api` skill reference in Anthropic's claude-tag-plugins repository lists these paths under `/api/0/organizations/{org}/issues/{issue_id}/`. The `tags/` path returns tag keys with counts. The `tags/{key}/` path returns the top values for one tag, while `tags/{key}/values/` returns all of its values, paginated. The `hashes/` path returns the issue's grouping hashes, which are for un-merge.

Notes are handled by `comments/`, which accepts GET and POST. The POST body is:

```json
{"text": "..."}
```